After acquiring a smaller rival, an interior-design assistant company runs two Anthropic organizations: its own on the Claude API and the rival's on Claude Platform on AWS. A design studio registered in the first is moved to the AWS path, and its requests return `400` with type `invalid_request_error`. The studio's label was copied correctly.

That label is a user profile ID, the `uprof_` value identifying one end customer's traffic. Format is only part of what these platforms check. Outside Microsoft Foundry, the check can also fail when the request comes from a different organization than the user profile does. Owning both organizations doesn't change that.

The fix is made on Anthropic's side. The company asks its Anthropic account team to have the Claude API organization share its user profiles with the organization on Claude Platform on AWS.